Leila runs platform engineering at an ad-tech company. Her Runway project has collected several routing setups over time: one needs a change, one is obsolete, and a new campaign tool needs its own. She would like her coding agent to handle the cleanup.

Runway calls these setups Model Router configurations, and the Runway Dev plugin in the Claude marketplace has five tools for managing them:

```
create_model_router
get_model_router
list_model_routers
update_model_router
delete_model_router
```

Going by the names, the job maps onto them one by one. `list_model_routers` shows what exists and `get_model_router` retrieves a single one. `update_model_router` covers the change, `delete_model_router` the obsolete setup, and `create_model_router` the new one.

The tools work through the Runway Dev MCP, which connects to Leila's Runway Dev account; she needs that account to access project resources. The plugin's skills also give guidance on integrating Model Routers.